**My assumption is that absolutely everything I do in Claude shows up on all my devices. True?**

Not quite everything. Four things sync across your phone, desktop, and the web: conversations, projects, memory, and preferences. The condition is that you are signed in. With that in place, you can start a conversation with Claude on your phone and finish it on your desktop or in a browser. The exception is Claude Cowork, where local sessions stay on-device. A local Cowork session run on one computer remains on that computer, unlike the conversations and projects that follow your signed-in account from device to device.